**Q: I'm curious why the prospect-intake workflow reads statements in parallel. I assume it's mostly about speed?**

Yes, speed is the reason the skill gives. The prospect-intake skill in Anthropic's Claude for Financial Advisors plugin says: "Reading a stack of statements one after another is the slowest part of this skill, and it gets slower the bigger the pile — which is exactly when the advisor is waiting longest." So the skill has Claude send one `statement-extract` subagent, a helper that reads a single file, for each of the prospect's files, all in one message, and the whole pile is read concurrently.